A sales analyst on Claude's Team plan wants a downloadable copy of what Claude remembers about her. A friend showed her a button for it, but her own Settings page doesn't have one.

In the new memory experience, Claude memory can be downloaded as a .zip of Markdown files. On the web or Claude Desktop, the path is Settings > Your Claude, then "Export" next to Export memory.

Several conditions hide the option. It doesn't appear if memory is off or if data export is blocked. On Team and Enterprise plans, users see it only when "Allow members to export their own data" is on for their organization, and owners don't see it. The analyst should check that her memory is on and ask whether that organization setting is enabled.